A Python script that calls Claude in Amazon Bedrock needs Anthropic's library for calling Claude from code, the Anthropic Python SDK, and it needs that library's Amazon Bedrock support as well. A single pip command installs both, after which the script can import the `AnthropicBedrockMantle` client. The package name to use is `anthropic[bedrock]`:

```bash
pip install -U "anthropic[bedrock]"
```